**Q: Closed my laptop lid while Claude Code was working. Does it recover?**

Often, yes. Claude Code retries a connection broken by your computer going to sleep at the same points where it retries a dropped connection: before Claude has completed any part of its response (thinking included), and after thinking has finished but before any text or tool call has begun. Once the retry label names the specific reason, it reads:

```
Connection lost while your computer was asleep
```

Recovery isn't guaranteed. If the turn ends after Claude has finished thinking but before any text or tool call, Claude Code shows this message:

```
Your computer went to sleep before a response was produced
```